**Getting both reasoning and a verdict from a model judge**

Scoring a retrieval augmented generation (RAG) system end to end means deciding whether each final answer is right. Anthropic's Claude Cookbook RAG guide, dated July 2, 2024, gave that decision to a second model. Claude 3.5 Sonnet read what Claude 3 Haiku had produced, labeled the Generated Answer, and checked it against the reference, labeled the Correct Answer. Each reply in that recorded run had two parts. The judge's reasoning went in `<explanation>` tags, and the true-or-false outcome went in `<is_correct>` tags, as in this shortened failing case:

```
<explanation>The Generated Answer is incorrect. ...</explanation>
<is_correct>false</is_correct>
```